A small agency maintains a PHP content-management system for local newspapers and wants Claude to propose headlines. The agency pays for its tools through AWS and would like to bill Claude the same way, with Anthropic still running the service.

Claude Platform on AWS provides that: Anthropic operates it, AWS IAM controls access, and AWS Marketplace handles billing. The PHP setup takes two Composer packages:

```bash
composer require anthropic-ai/sdk aws/aws-sdk-php
```

The client class is `Anthropic\Aws\Client`. It needs an AWS region and the ID of the agency's Claude workspace, which can be given as named arguments:

```php
$client = new Anthropic\Aws\Client(awsRegion: '...', workspaceId: '...');
```

When `AWS_REGION` and `ANTHROPIC_AWS_WORKSPACE_ID` are set in the environment, the arguments can be dropped:

```php
$client = new Anthropic\Aws\Client();
```

Both values are required and have no default. Headline requests use bare model IDs such as `claude-sonnet-5-6`.